**Q: The S3 Inventory reports from three weeks back have vanished from our EFS bucket. Did something break?**

That's the lifecycle configuration working as designed. The setup file for customer-owned storage in Enterprise Frontier Safeguards (EFS, in beta), which keeps safety data in your own Amazon S3 bucket, expires inventory reports after 14 days, so a three-week-old report is past its date.

Three other housekeeping rules run on the same bucket. Old object versions under `slab/` and `media/` are deleted after 3 days. Multipart uploads that never completed are stopped after 7 days. Leftover delete markers are removed. Transcripts and Safety Case files have separate expiry rules of their own.